**Before I add Screen Browser from the Claude marketplace, I want to confirm what ships with it. Two pieces, one of them pointing at an outside host, correct?**

Correct. The Screen Browser plugin's "What's included" list has two entries, and their names differ only in capitalization. The first is Screenbrowser, with a capital S, which is a connector: the part of the plugin that links to a host, and its entry reads "Connects to mcp.screenbrowser.com". The second is `screenbrowser`, all lowercase, which is the component for recording a video of a web app with Screen Browser.